# Runbook: EDR install results you can't confirm

Claude Desktop reports on the install of an endpoint detection and response (EDR) sensor in Claude's virtual machine (VM) through events sent to your OpenTelemetry collector. Three situations leave the true outcome open, and each has its own handling.

## A failed event of kind `unknown`

When `lam_vm_edr_extension_install_failed` has `edr_outcome_kind` equal to `unknown`, Claude Desktop couldn't find out what happened. The VM missed the time limit, stopped or restarted, or returned an answer that the app rejects. Don't assume either way about the script, since it may or may not have run.

- Read `edr_outcome_reason`, commonly `deadline_exceeded`, `vm_stopped` or `malformed_status`.
- For `malformed_status`, read `edr_malformed_check` to see which check the VM's answer didn't pass.
- For an interrupted run, read `edr_last_observed`, the final state that Claude Desktop saw.

## A completed event with `test_hooks_latched` set to `true`

The expected value of this attribute is `false`. If `lam_vm_edr_extension_install_completed` comes from a released build with the value `true`, record that install as unconfirmed. Then find out how the app was started.

## No event for a start

Draw no conclusion from silence. Claude Desktop makes one attempt per batch, and a batch that your collector doesn't accept is dropped. Quitting the app can also lose a record. An install that succeeded and an install that failed can therefore both leave nothing in your logs.